**Troubleshooting: grouped usage rows don't add up**

Applies to the legacy Claude Enterprise report `GET /v1/organizations/analytics/usage_report` (API key with the `read:analytics` scope; new integrations use `GET /v1/organizations/analytics/usage`).

*Team rows sum to more than the organization used.* Grouping by `rbac_group_id` follows any-membership semantics: a user who belongs to several RBAC groups (teams) adds their full usage to the row of each group. The named-group rows therefore overlap. Run the same query without `group_by[]` to get the true org total, which arrives as a single combined row in each bucket that has data.

*Grouped rows sum to less than the ungrouped row.* A time bucket's `results` array holds one row per group but stops at the top 100 groups. A group beyond the cap has no row in that bucket, and there is no remainder row.

*Per-user rows fall short of the Claude Tag total.* Claude Tag is Claude in Slack. `claude_tag_user_id`, a Slack user ID such as `U0123ABCDEF` rather than a claude.ai user ID, is null when usage isn't attributed to a single user, as with `monitoring` and with `proactive` usage that Claude initiated. It is also null outside Claude Tag, and it cannot be combined with `group_by[]=rbac_group_id` or `rbac_group_ids[]`.

*Some Claude Tag usage shows no channel.* `slack_channel_id` is null for some Claude Tag usage with no channel recorded, for usage recorded before channel attribution was enabled, and for everything outside Slack.

*The `claude_meetings` product row looks small.* That value covers work that Claude Meetings runs for the organization rather than for a user account. Some of that work is reported under `claude_code`, including work from before the organization's reports began to show `claude_meetings`. Other Claude Meetings usage, such as Claude using a member's connectors in a meeting, counts as that member's own usage.